An infrastructure engineer, Ola, inherits a provisioning template that writes every Claude Code switch out explicitly, with `false` for anything meant to be inactive. His intention is to let the tool report its errors, and the template produces this entry:

```json
{
  "env": {
    "DISABLE_ERROR_REPORTING": "false"
  }
}
```

The entry does the opposite of what he wants. `DISABLE_ERROR_REPORTING` opts Claude Code out of error reporting when it has any non-empty value. Unlike most on/off variables, `0` and `false` still count as opting out.

The only way to turn error reporting back on is to unset the variable, so Ola removes the line from the template. A removal from a settings file takes effect at the next launch of `claude`. To opt out deliberately, he would set the value to `1`.